**Mobile participants can watch but not present**

Someone joining from iOS/iPadOS or Android can see a shared screen and view a whiteboard, just as users of Chrome, Firefox, Safari and Edge can. What the mobile platforms lack is sending a screen share, giving remote control and editing a whiteboard, which are supported on those four browsers only. This split belongs to the Zoom Meeting SDK for Web, according to the browser support reference in the Zoom plugin, a partner-built Claude plugin in anthropics/knowledge-work-plugins.